**Q: I heard the lessons in Anthropic's Bedrock prompt engineering tutorial give you a spot to change the prompts and try them yourself. Is that accurate?**

That's accurate. Every lesson in the Bedrock Edition of Anthropic's Prompt Engineering Interactive Tutorial, part of the anthropics/courses GitHub repository, has an area at the bottom called the "Example Playground". There you are free to experiment with the examples from that lesson and see for yourself how changing a prompt can change Claude's response. For instance, after reading Chapter 2, Being Clear and Direct, you could reword one of its example prompts in the playground and compare the result with the original.